`tunnel-gateway` is one of the two container images in the MCP tunnel stack for Claude Enterprise. It serves two roles, running the setup component and also `mcp-proxy`, which is the stack's own proxy. The other image is `tunnel-client`. When you work out which images need a change, such as trusting a forward proxy's certificate authority, these two are the complete list.